**An Access Transparency event came back without `reason_code`. I'd just skip that key when I rebuild the leaf, yes?**

No, keep the key and give it the value `null`. Both leaf versions of the beta transparency log, `0x01` and `0x02`, always hold the same 11 required top-level keys. In sorted order they are:

```
accessed_at, accessor_department, actor, created_at, id,
organization_id, organization_uuid, reason_code,
resource_details, type, workspace_id
```

Whether the Activity Feed omits a required field or serves it as `null`, the leaf gets `null`, so your case produces `"reason_code":null`. Don't substitute `""` for it. An empty string is a distinct value from `null`, which means a field served as `""` stays `""` and a missing one never becomes `""`.